**When the advisor tool pays for itself on agent work**

`advisor_20260301`, the beta tool through which a Claude executor model consults a higher-intelligence advisor model, delivers more intelligence at similar cost on coding and agent tasks under one condition: it has to reduce the total number of tool calls and the length of the conversation. Two timings drive that gain. The first call comes early, once a few exploratory reads are in the transcript. On difficult tasks, a final call follows after file writes and test outputs have been recorded.